**Keeping Claude Code work off the virtual desktop itself**

An organization that gives staff Windows virtual desktops (VDI) may prefer that sessions in the Code tab of Claude Desktop run on remote machines rather than on those desktops. Claude Desktop supports that arrangement through two administrator actions: turn off local sessions, and distribute SSH connections. SSH sessions don't need nested virtualization on the virtual desktop.